`client.user_profiles.action_urls.create` in Anthropic's Python SDK makes the standard Verification Portal enrollment link, which an end customer opens to link their user profile to their Anthropic organization. It isn't under the beta namespace. Pass the user profile ID and the action, then read `.url` from the result:

```python
client = anthropic.Anthropic()

action_url = client.user_profiles.action_urls.create(
    "uprof_011CZkZCu8hGbp5mYRQgUmz9",
    action={"type": "enroll_end_user"},
)

print(action_url.url)
```

Claude Platform on AWS uses a different method, and that one is in beta: `client.beta.user_profiles.create_enrollment_url()`.